# How to Check Whether a Book-Length Job Fits a Claude Model

Suppose that a 400,000-word archive of transcripts must go into one request and produce a 100K-token written result. These steps test the job against Claude Opus 4.5 and newer models.

1. **Check the input type.** Claude Opus 4.5 accepts text and images and returns text, so transcripts qualify.

2. **Compare word count with the context window.** Opus 4.5 has 200K tokens of context, roughly 150k words, so the archive does not fit. Claude Fable 5.2, Opus 5.6, Sonnet 5.6 and Haiku 5.5 each have 1M tokens. Use the right conversion: on the current tokenizer, which arrived with Claude Opus 4.7, 1M tokens is roughly 555k words or 2.5M Unicode characters. The figure of about 750k words applies only to earlier models. At 555k, the archive fits.

3. **Compare the result with max output.** On the synchronous Messages API, Opus 4.5 stops at 64K tokens, short of 100K. The four current models allow 128K.

4. **If the result exceeds 128K, look at batches.** With the beta header `output-300k-2026-03-24`, the Message Batches API supports up to 300k output tokens on Claude Opus 4.6, 4.7, 4.8, 5 and 5.5, Claude Sonnet 4.6, 5 and 5.5, and Claude Haiku 5.5. Opus 4.5 is not listed.

5. **Pick by price.** The recommended replacement for Opus 4.5 is Claude Opus 5.6, the current Opus model, at $4 input and $20 output per million tokens, compared with $5 and $25. Fable 5.2 costs $8 / $40, Sonnet 5.6 costs $2 / $10, and Haiku 5.5 starts from $0.10 / $0.50.